**If I paste a few screenshots into Claude Code, how do I say which one I'm talking about? And can Claude treat them like real files?**

Claude Code 2.1.83 addressed both questions. Pasting an image inserts an `[Image #N]` chip at the cursor, where `N` stands for a number. Because the chip lands at that spot in your text, you can refer to each image positionally within the prompt.

As for files, the same release let Claude reference the on-disk path of clipboard-pasted images for file operations. A picture that came from your clipboard therefore has a path that Claude can work with.